Exit status 2 from `claude self-hosted-agent-proxy run` means that Claude Code's self-hosted Agent Proxy failed to start because of its configuration: a setting is missing or invalid, or the proxy can't use the log file or the hooks folder. The message identifies the environment variable and leaves out its value. A missing path for the interception certificate authority (CA) file, for example, gives:

```
invalid setting: SELF_HOSTED_AGENT_PROXY_CA_FILE: required
```